**Inheriting an agent with no idea what it costs**

Priya has taken over a support-triage agent built on the Claude API, and her manager wants the bill lowered. She cannot tell whether any change helps, because nobody ever measured the starting point.

She needs a baseline run: the agent, untouched, scored on a small eval (tasks with known-good answers) for pass rate and cost per task. The Claude Cookbook guide "Cost Optimization on the Claude API", published August 9, 2026, did this with an insurance-claims agent. It ran Opus at effort=high with a full tool loop, no caching and no context management over ten human-labeled claims. The run scored 10/10 correct in 36 turns, at $0.2906 per task and $2.9063 in total. That figure of about $0.29 became the number that later optimizations had to beat. Outputs are nondeterministic, so a rerun can land elsewhere. Priya records her own baseline before changing anything.